**`defaultModelEffort`, `maxEffort`, and `alwaysStartWithDefaultModel`**

These three controls came to third-party (3P) deployments with Claude Desktop v2.110.0 on 2026-09-15. `defaultModelEffort` sets the effort level at which the default model starts. `maxEffort`, placed on an `inferenceModels` entry, hides that model's higher effort levels and holds Code sessions to the cap. `alwaysStartWithDefaultModel` starts every new conversation or task on the default model and stops saving a person's model and effort changes as their default.